**Discouraged and recommended choices when building a Claude Cowork plugin**

The create-cowork-plugin skill, found in the cowork-plugin-management plugin of Anthropic's knowledge-work-plugins GitHub repository, guides the creation of new plugins: directories that extend Claude with skills, agents, hooks and MCP server integrations. Four of its best practices can be read as a contrast between a weaker choice and the one it recommends.

| Decision | Weaker choice | What the skill recommends |
|---|---|---|
| Number of components | Five half-baked components | The minimum viable set, even a single well-crafted skill |
| Wording of an instruction | "You should parse the config file" | "Parse the config file" |
| Paths inside the plugin | Hardcoded paths | `${CLAUDE_PLUGIN_ROOT}` |
| Descriptions | No trigger phrases or examples | Specific user phrases for skills, `<example>` blocks for agents |

On size, the skill holds that one carefully made skill is more useful than five unfinished components, so a new plugin should begin small.

The wording row shows the imperative style. Each instruction in a skill opens with its verb, without a lead-in such as "You should".

The path rule is stated without exceptions. Under the heading of portability, the skill says always to use `${CLAUDE_PLUGIN_ROOT}` when one part of a plugin refers to another, and never to hardcode the location.

Descriptions differ by component type. For a skill, which supplies knowledge or a user-initiated action, the description should carry trigger phrases, meaning the particular words users would say. For an agent, which carries out an autonomous multi-step task, the description should include `<example>` blocks.